**New to Anthropic's Rust SDK. How do I get at Managed Agents agents, and is there a list of method signatures somewhere?**

Reach them by chaining method calls on the client:

```rust
client.beta().agents()
```

Both `beta()` and `agents()` take parentheses in Rust. The Anthropic Java SDK uses the identical form, `client.beta().agents()`, whereas the Python, TypeScript and Ruby SDKs write `client.beta.agents` without calls.

For signatures, open the Rust SDK repository at `https://github.com/anthropics/anthropic-sdk-rust`, which lists its method signatures in `api.md`. The Managed Agents types there carry the `BetaManagedAgents*` prefix. Claude Managed Agents support in the SDKs is beta, which is what the `beta()` step in the chain reflects.